**Q: What order should I do things in when I'm refining a prompt for Claude? I've been changing wording at random.**

Claude Academy's "Claude with Amazon Bedrock" course teaches an iterative cycle of five steps:

1. Set a goal.
2. Write an initial prompt.
3. Evaluate the prompt.
4. Apply a prompt engineering technique.
5. Re-evaluate to verify that performance is better.

Steps 4 and 5 are the ones that repeat as you refine the prompt. In practice, you decide what the prompt must achieve, get a first evaluation result, and then alternate between applying a technique and running the evaluation again. The re-evaluation is what verifies that a change helped, which random rewording never tells you.